**Q: I've built plenty of tool integrations, and my instinct is one reusable "send email" template with flexible parameters. Is that the right design for actions in the Claude Agent SDK email-agent demo?**

The demo's Actions Specification (v2) asks for the opposite. Actions, the one-click operations offered in chat, should be extremely specific to the user's actual workflow. Its good example is "Send payment reminder to ACME Corp for Invoice #2024-001 (15 days overdue, $5,000)". Its bad example is "Send email".

The rule covers the templates too, and not only the button labels. Each template should be tailored to the user's specific workflows, vendors, teams and processes, so you'd write `send_payment_reminder_acme` rather than `send_email`. The agent then supplies the details of the individual case, such as the invoice number and amount.